Viewing Claude API and Anthropic SDK traces in an observability tool takes a platform that accepts OTLP (OpenTelemetry Protocol), and Anthropic names 19 partners that do. The OpenTelemetry tracing partners are Langfuse, LangSmith, Braintrust, Arize AI, Raindrop, Sentry, Splunk, Datadog, Dynatrace, New Relic, Honeycomb, Elastic, Grafana Cloud, Pydantic Logfire, Mixpanel, PostHog, Snowflake, Databricks and Amazon CloudWatch Omni. Platforms outside these 19 remain eligible if they accept the protocol.